# Questions and Answers on Drafting with the Litigation Counsel Plugin

These answers concern `litigation-legal`, the Litigation Counsel Plugin in Anthropic's claude-for-legal repository.

**How does the plugin prepare a demand letter?**
It works in two steps. The demand-intake skill gathers context adaptively, covering parties, facts, leverage and privilege filters. The demand-draft skill then passes through an FRE 408 / privilege gate before drafting a `.docx`. It also writes a post-send checklist and offers to create a matter.

**Why does the draft letter contain `[CITE:___]`?**
That marker is a placeholder for legal authority, and counsel fills or confirms it before sending.

**What kinds of chart can claim-chart produce?**
There are two. One is a patent claim chart for infringement, invalidity or review. The other is a civil element chart for any cause of action or defense. Mapping is element by element, every cell is pin-cited, and gaps are detected. A cause-of-action template library comes with the skill.

**How can a reviewer tell where a citation came from?**
The tag shows it. Citations retrieved through the research connectors CourtListener, Trellis, Everlaw or Aurora are labeled with their source and are traceable. Citations from the model's knowledge or from web search are marked `[verify]` or `[verify-pinpoint]` and should be checked against a primary source before anyone relies on them. The tiers direct verification time to where it matters.

**Which general connectors are included?**
The `.mcp.json` file ships with Slack, for searching messages, reading channels and finding discussions, and Google Drive, for searching, reading and fetching documents.

**Is any connector required?**
No. The plugin is designed to be useful with nothing connected, and integration skills for Relativity, DISCO, CLMs or email can be added without changing its core architecture.